**Q: I'm new to the Zoom Windows Meeting SDK. Are the controller objects only for doing things like muting someone, or can I also ask them about the current state?**

They do both. The SDK architecture guide in the Zoom plugin of anthropics/knowledge-work-plugins divides controller methods into actions and queries. A controller is the object that gives access to one feature, such as audio, chat or participants.

Actions change state:

```cpp
audioCtrl->MuteAudio(userId, true);
chatCtrl->SendChatTo(L"user", L"hello");
```

Queries return information:

```cpp
bool isMuted = audioCtrl->IsAudioMuted(userId);
bool isHost = participantsCtrl->IsHost(userId);
```

The audio controller shows the pairing well, since it mutes a user with `MuteAudio` and reports whether that user is muted with `IsAudioMuted`. Sending a chat message is an action on the chat controller, and checking who is host is a query on the participants controller.